**I'm new to the organization Plugins endpoints in the Claude API. A colleague told me a member who owns a plugin can only share it with the whole organization, all or nothing. Is that how it works?**

No, your colleague has named only one of three possibilities. The owner of a member-owned Plugin can have given a share to every member of the organization, to an RBAC Group, or to one individual member. Sharing with the entire organization is the broadest case, but a share can also go to a group or to a single person. The List Plugin Shares endpoint, `GET /v1/organizations/plugins/{plugin_id}/shares`, returns shares of all three kinds for the Plugin you name, with the most recently granted one first.